**Our Claude Enterprise org is on a HIPAA-ready configuration, and a sister org uses CMEK. Can either of us turn on the unified chat and Cowork experience, and who has to do it?**

Both can. In an update dated December 15, 2026, Anthropic said the unified Claude experience had become available for Claude Enterprise organizations that use customer-managed encryption keys (CMEK) or a HIPAA-ready configuration. The steps differ. With CMEK, an Owner can turn it on directly. With a HIPAA-ready configuration there are two steps in order: the Primary Owner first applies the unified HIPAA configuration, and then an Owner can turn the experience on. Your organization therefore needs its Primary Owner to act first, while the CMEK organization needs only an Owner.